Leftover chats, original uploads, published artifacts, files on users' computers or self-hosted runners, scheduled tasks that keep running, pre-upgrade sessions, and a portion of the remote sessions can all still exist once a claude.ai project is gone. This applies to projects in the new projects experience at Claude Enterprise organizations. A 200 response means the project itself is deleted, not that every related item is. The operation with these limits is the Compliance API's Delete project endpoint.